The `status` argument in anthropics/commerce-agents is a few words for the person waiting. Every tool that is not a presentation tool may take it first (`with_status` in `commerce_common/execution.py`). The field itself is bare, and the prompt describes it once, through `status_rule`. The executor drops the argument before the call runs, the runtime emits it as the `label` of the `tool_call` event, and the web layer shows it as the activity line. The MCP servers build their tools without it.